One visitor to a museum got an oddly worded answer from the exhibit guide app, and the developer has only the saved response from creating that conversation. Some conversations run with a swapped model as an experiment. Which settings were in effect, and which stored configuration did they start from?

The saved response from Claude Managed Agents answers both questions. When a session is created with the `agent_with_overrides` form, which replaces parts of a stored agent's configuration for that session only, the response's `agent` object shows the configuration after the overrides were applied. A `model` override of `claude-opus-5-6` is therefore what appears there. The `id` and `version` in that same object still identify the base agent, since an override creates neither a new agent nor a new version. Reading those two fields leads back to the exact agent version the session was built on.